# How to make a Claude Tag bundle apply in Slack

A new Claude Tag bundle, the package of access that Claude uses in Slack, applies nowhere until you add places to it. A place is **Slack** (every connected workspace and channel), one workspace, one channel, or a group of channels matched by name.

**Before you start.** Pair a Slack workspace and create the bundle. You need to be an Owner in your Claude organization or a Claude Tag admin to choose where a bundle applies. Attaching a bundle to channels by name is restricted further and needs an Owner. The settings are at `claude.ai/admin-settings/claude-tag`, and you can work from either side.

**Starting from the bundle**

1. Open the bundle on the **Bundles** tab.
2. Find **Where it applies**.
3. For **Slack** or a workspace, turn on its switch. For a channel, select **Add place**, pick the channel under **Where**, and select **Add**.
4. Select **Save changes**.

**Starting from the workspace or channel**

1. On the **Channels** tab, open the workspace's or channel's page.
2. Under **Claude's access**, select **Add**.
3. Choose **Bundle** and pick the bundle.

**Test in a new top-level thread.** The change takes full effect in new threads only. A thread that is already running keeps the skills, plugins and custom instructions it started with, so testing there can make a correct setup look broken. Connectors are a partial exception: one added after a thread started still works in that thread if you ask Claude to use the service by name.